**`~/.ssh/config` in Claude Desktop SSH remote sessions**

The user's `~/.ssh/config` file holds per-host SSH settings, and Claude Desktop applies the host's entry when it opens an SSH remote session. If the device's OpenSSH client makes the connection, the `ssh` program reads that entry itself. Settings such as `ProxyJump`, certificate host keys and GSSAPI authentication therefore take effect. One limit remains in place: Claude Desktop connects only to the resolved hostname that passed `sshHostAllowlist`, even though `ssh` handles the entry.